**Recipe: deriving batch `custom_id` values from file names in Python**

Suppose a folder of meeting notes needs summaries, and files carry names like `Q3 plan (final).txt`. The Message Batches API, which processes Claude Messages requests asynchronously, takes a list in its `requests` parameter. Every item pairs a unique `custom_id`, which identifies that request, with a `params` object holding standard Messages API parameters.

A raw file name often fails as an identifier. A `custom_id` must match `^[a-zA-Z0-9_-]{1,64}$`, meaning 1 to 64 characters drawn from letters, digits, hyphens and underscores. Spaces, dots and parentheses are outside that set. The Python SDK code below replaces such characters, shortens the name, and prefixes a counter so that two similar names stay distinct.

```python
import re
import anthropic
from anthropic.types.message_create_params import MessageCreateParamsNonStreaming
from anthropic.types.messages.batch_create_params import Request

client = anthropic.Anthropic()

notes = {
    "Q3 plan (final).txt": "We agreed to ship in May.",
    "Q3 plan [final].txt": "Hiring is paused until June.",
}

requests = []
for i, (name, text) in enumerate(notes.items()):
    slug = re.sub(r"[^a-zA-Z0-9_-]", "-", name)[:50]
    requests.append(
        Request(
            custom_id=f"{i}_{slug}",
            params=MessageCreateParamsNonStreaming(
                model="claude-opus-5-6",
                max_tokens=1024,
                messages=[{"role": "user", "content": f"Summarize: {text}"}],
            ),
        )
    )

message_batch = client.messages.batches.create(requests=requests)
```

Both sample names reduce to the same slug, so the counter is what keeps them unique. The two types come from different modules: `Request` lives in `anthropic.types.messages.batch_create_params`, and `MessageCreateParamsNonStreaming` lives in `anthropic.types.message_create_params`.

Before running this over the full folder, send one `params` payload through the ordinary Messages API. The batch checks `params` asynchronously, and any validation error reaches you only after the whole batch has finished processing.